People upload a lease to an apartment-hunting app and usually ask just two or three questions about it. The developer suspects that so little repetition can't justify paying extra to store the document between calls to Claude Sonnet 4.6.

Prompt caching on the Claude API pays back quickly. The 5-minute cache saves money after one cache read, and the 1-hour cache saves money after two.

The multipliers on base input price show why. On Claude Sonnet 4.6 a read costs 0.1x; some other models charge less. Two uncached requests cost 2x. A 5-minute write (1.25x) plus one read totals 1.35x, which is already cheaper. A 1-hour write (2x) plus one read totals 2.1x, slightly more than 2x, but with a second read it totals 2.2x against 3x uncached. Rapid follow-ups suit the 5-minute cache, while the 1-hour cache needs at least two later reads.